`AnthropicBedrock` and `AsyncAnthropicBedrock` are the Bedrock clients in the `anthropic` Python SDK. Code written for 0.x may construct them in a way that relies on the old region fallback, so every construction site needs review when the project upgrades to 1.x. Searching for each class name followed by an opening parenthesis lists those sites.

```bash
rg -n -F -e "AnthropicBedrock(" -e "AsyncAnthropicBedrock("
```